Proxy ports for the network requests of sandboxed Bash commands are set separately by protocol in the Python Agent SDK. Each takes an `int`, and each is `None` when you leave it out. For a SOCKS proxy, the key is `socksProxyPort`. For an HTTP proxy, the key is `httpProxyPort`. Both are optional members of `SandboxNetworkConfig`, so you can set just one of them.

```python
from claude_agent_sdk import ClaudeAgentOptions

options = ClaudeAgentOptions(
    sandbox={"enabled": True, "network": {"httpProxyPort": 3128}}  # example port
)
```